**Decision guide: tailoring sections 10.1.10 and 10.1.11 to a trial**

Authors using FDA-Clinical-Protocol-Template.md, from the clinical-trial-protocol skill in Anthropic's anthropics/healthcare repository, face several choices that depend on the trial. The template is a suggested format for Phase 2 and 3 trials funded by the National Institutes of Health (NIH).

**Does the investigator agreement already include a statement on deviations?** If it does not, section 10.1.10, "Protocol Deviations", should state that deviations from the protocol are not allowed. Whatever the answer, the protocol should describe how deviations will be detected, reviewed and reported.

**Will there be a way to approve deviations?** Provisions for approval can be described in the same place. The template treats this as optional.

**Does the study have multiple investigators?** Section 10.1.11, "Publication and Data Sharing Policy", calls for the publication and authorship policies to be described. Its illustration for a multi-investigator study is a statement that an Executive Committee will be responsible for developing publication procedures and resolving authorship issues.

**Are the publication details kept in the Manual of Procedures (MOP)?** If so, section 10.1.11 should refer to the MOP. Authors are also directed to their specific contract, grant and/or Clinical Trials Agreements.

**Will the NIH-funded research generate large-scale genomic data?** If so, the NIH Genomic Data Sharing Policy applies, as the template describes it. The policy reaches both human and non-human data and extends to the use of those data for subsequent research. Genome-wide association studies (GWAS), single nucleotide polymorphism (SNP) arrays, and genome sequence, transcriptomic, epigenomic and gene expression data are all included among large-scale data.